**How long the old access token survives a refresh**

Only a few minutes. After your back end refreshes a Linked billing customer's OAuth tokens (Claude Platform OAuth, beta), the access token that was in use before soon stops being accepted. A client that never received the new token, such as a sandboxed agent whose credentials file wasn't rewritten, sees its requests fail once those minutes pass. The response to the outdated token is `401 authentication_error`.